**Workflow in Tines 3B is misbehaving. Can Claude help debug it?**

It can, once the Tines 3B connector from the Claude marketplace is added. The connector has a run-and-debug capability: Claude can trigger workflows and then inspect their runs, executions, outputs, and logs. Among the connector's tools are `execute`, `get_execution`, and `get_execution_logs`. In practice you can ask Claude to trigger the workflow, look at what the execution produced, and read through the logs with you in the same conversation, all under your own 3B account's permissions.